**I want to hand a test case in a TestDino manual run to a colleague. The field is called `assigneeUserId`, so I guess her email won't work and I need to track down her user ID first?**

Her email will work. Despite the name, `updates.assigneeUserId` in TestDino's manual-run tools can be given as either a user ID or an email address. The testdino-manual-runs skill in the TestDino plugin states this, and one of its sample requests relies on it: "assign TC-156 in RUN-12 to alice@example.com".

Assigning a case is done with the `update_run_test_case` tool. In the skill's preferred flow, Claude first calls `list_run_test_cases` for the run and then makes the assignment.